**Q: My gitlab.com remote uses SSH, so I don't need a token for Claude Code's `/ship`, do I?**

SSH doesn't exempt you. On gitlab.com, bitbucket.org, and Azure DevOps, `/ship` needs a saved sign-in, usually a token, for HTTPS and SSH remotes alike.

You may have one already, so start by typing `/ship`. When git holds a sign-in that your host accepts, `/ship` can commit, push, and open the pull request right away. If you already use the GitLab CLI (`glab`), `/ship` can use that sign-in to open the pull request, which GitLab calls a merge request.

One exception applies on these hosts: `/ship` doesn't push for you with a Claude API key, a cloud provider such as Amazon Bedrock, a Claude apps gateway, or a HIPAA-ready organization.